**Requirements for memory stores in self-hosted sandboxes**

Memory stores in Claude Managed Agents self-hosted sandboxes (beta on the Claude API) have four requirements:

1. A worker that mounts memory stores, either `ant` CLI 1.33.0 or later or `EnvironmentWorker` from the Python, TypeScript, or Go SDK.
2. A POSIX filesystem, which excludes Windows hosts.
3. A writable `/mnt/memory` directory, which macOS hosts prepare with their own steps.
4. The work item's secret, forwarded to the worker. This one applies if your own code launches the worker.